The NIH/FDA protocol template in Anthropic's clinical-trial-protocol skill includes example text saying that all unanticipated problems (UPs) should be reported to appropriate institutional officials (as required by the institution's written reporting procedures), the supporting agency head or designee, and the Office for Human Research Protections (OHRP). The deadline is left as `<insert timeline in accordance with policy>`. It is counted from the Institutional Review Board's receipt of the report of the problem from the investigator.